**Grouping by a tag key that was never created**

Suppose a request to the Usage and Cost Analytics API groups usage by a project tag key that nobody in your organization has created. The request fails, and the place to verify the key is https://claude.ai/admin-settings/tags, the claude.ai tags page that shows each tag's name. A request also fails when your organization lacks access to project tags altogether. In both situations the status that comes back is `400`. Reports by project tag are in beta.